For a fantasy-football recap writer, a developer once built a class that sits in front of the real network transport, records each Claude call, and forwards it. During the upgrade to the `anthropic` Python SDK 1.x, they changed the class's parent and considered the job finished.

A wrapper like `class TracingTransport(httpx.BaseTransport)` has two places to convert. SDK 1.x is built on `httpx2`, the API-compatible fork of `httpx`, so the class must subclass the `httpx2` base, and the inner transport it delegates to must also be an `httpx2` one. If the inner `HTTPTransport()` stays on old `httpx`, the wrapper hands the SDK `httpx.Response` objects.

```python
import httpx2

class TracingTransport(httpx2.BaseTransport):
    def __init__(self):
        self._inner = httpx2.HTTPTransport()
    # tracing and delegation to self._inner as before
```

Because `httpx2` has the same classes and behaviour, the tracing logic itself carries over.